An HR manager with no legal training is asked to review the enforcement section of her company's draft AI policy and expects dense legal wording. The policy-starter skill in the ai-governance-legal plugin, published in Anthropic's claude-for-legal repository, is written with readers like her in mind. It reminds Claude that the document reaches HR, IT and the broader business, not just legal, and tells it to keep the language plain enough for non-lawyers to follow. Precision is still there, carried elsewhere. In the skill's words, "The legal precision is in the `[review]` flags and the sources, not in jargon." The `[review]` flags mark the choices left for a person to decide, and the sources show where rules came from.